A minimal container that health-checks a parking-permit portal has curl and AWS credentials but no language runtime. Its owner wants it to confirm that Claude answers over US-only routing on Amazon Bedrock.

A raw `InvokeModel` request to the `bedrock-runtime` endpoint works with no SDK. The model ID goes in the URL path, and its `us.` prefix selects the US regional endpoint, which covers `us-west-2`. Curl signs the request through `--aws-sigv4`, takes the access key and secret through `-u`, and passes the session token in a header:

```bash
curl https://bedrock-runtime.us-west-2.amazonaws.com/model/us.anthropic.claude-opus-5-6/invoke \
  --aws-sigv4 "aws:amz:us-west-2:bedrock" \
  -u "$AWS_ACCESS_KEY_ID:$AWS_SECRET_ACCESS_KEY" \
  -H "x-amz-security-token: $AWS_SESSION_TOKEN" \
  -H "content-type: application/json" \
  -d '{
    "anthropic_version": "bedrock-2023-05-31",
    "max_tokens": 1024,
    "messages": [{"role": "user", "content": "Reply with OK"}]
  }'
```

The JSON body carries `anthropic_version`, `max_tokens` and `messages`. The region `us-west-2` appears twice, in the hostname and in the signing string.